Getting transcripts into a database or search index that you run is one documented reason to use Zoom AI Services Scribe. The approach is an ETL (extract, transform, load) pipeline driven by webhooks, which ends by writing each transcript to that database or index. This webhook-driven pipeline is listed as a high-level scenario in the `scribe` skill of the partner-built Zoom plugin for Claude, published in the GitHub repository anthropics/knowledge-work-plugins.